`getEnvelopes` is the DocuSign tool behind the Signatures section of the business-pulse skill in Anthropic's Small Business plugin. If DocuSign is connected, the skill calls it filtered to sent status in order to find unsigned envelopes. Any envelope that has been sitting unsigned for more than 3 days is flagged by name in the report. When DocuSign is not connected, the Signatures section is omitted.